**Q: My browser runs somewhere Claude's bash tool can't reach. Should the completed-download event still say where the file was saved?**

Leave `path` out in that setup. For the Claude API's browser use tool (`browser_toolset_20260801`), the `download_completed` event has two required fields, `download_id` and `url`, and two optional ones, `path` and `size_bytes`. Include `path` only when another tool in the same environment, such as the bash tool or the `file_upload` member, can read the file at that location. Otherwise the `download_id` you assigned is the download's only identifier.

```json
{
  "type": "download_completed",
  "download_id": "dl-1",
  "url": "https://example.com/pricing/price-list.csv",
  "size_bytes": 48213
}
```

Place this entry in the `state_changes` array of the `browser_state` block, on the result of whichever later call is running when the download completes.